`getZRSettings`, `updateZRSettings` and `ZoomRoomsControls` are three per-room operations in the Zoom Rooms API, listed in the Rooms reference of the Zoom plugin for Claude (anthropics/knowledge-work-plugins). `getZRSettings` reads one room's settings and `updateZRSettings` changes them, both on `/rooms/{id}/settings`. `ZoomRoomsControls`, summarized as "Use Zoom Room controls", is a `PATCH` on `/rooms/{id}/events`. These path templates name their parameter `{id}` rather than `{roomId}`.

```
GET   /rooms/{id}/settings   getZRSettings
PATCH /rooms/{id}/settings   updateZRSettings
PATCH /rooms/{id}/events     ZoomRoomsControls
```